**Decision guide: getting more out of a Claude subscription**

Start by identifying which constraint you are facing, because Claude has two that behave differently. Usage limits govern how much you can interact with Claude over a period of time. Length limits come from the context window, the amount of information Claude can work with in a single chat.

**If you run out of usage:**

- *You want a larger allowance.* Compare plans. Pro, Max, Ultra, Team and the other subscriptions have different usage allowances, and paid plans offer higher limits.
- *The five-hour session limit keeps stopping you.* Verified Ultra accounts don't have that limit.
- *You need more than your paid plan includes.* On Pro, Max, Ultra, Team or seat-based Enterprise, you can purchase usage credits.
- *Your organization is on a usage-based Enterprise plan.* Usage there is based on consumption.

**If one chat cannot hold your material:** look at the model, since the context window size depends on it. On paid plans the newest models support up to a 1M token context window, and other models support 500K or 200K tokens. Part of the window is always reserved for Claude's response, which makes the longest possible conversation slightly smaller than the full figure.

**Before you commit:** today's usage limits may change. Anthropic can adjust them at its discretion to manage capacity and ensure fair access for all users. It may, for example, apply weekly and monthly caps or limit model and feature usage. Uninterrupted service is not guaranteed.